`attributionProject`, the Claude Code key that names a claude.ai Project for usage reports, depends on folder trust when it sits in a repository's own settings files. Claude Code uses it from there only if the repository's folder is trusted, or a folder above it whose trust covers it. For `claude -p` and SDK runs, the key is read from a repository's files only when that trust already exists, directly or through a higher folder.